**Questions and answers on merged agents in the single-agent-loop-kit**

These answers concern step 2 of Anthropic's single-agent-loop-kit, where two subagents become one and the result is scored on an eval.

*What happens to the two tool lists?*
They are combined. Duplicate wrappers around the same API go away, and tools are grouped by what the user wants rather than by API. Where one tool's output is always another's input, a single tool is written that performs both lookups and returns both results.

*How is the merge scored?*
The eval is run as the next variant, a `change.md` file is written in the variant directory, and the run is compared with the last variant that was kept:

```bash
python3 <skill folder>/scripts/compare.py .claude/hillclimb/<flow> <last kept variant> <this variant>
```

In `change.md`, the first line states what changed in one sentence, and the remainder explains why.

*Is a passing task enough evidence?*
Not for tasks that run both agents of the pair. Claude is told to open those traces even when they passed and to confirm that the second half really used what the first half found, such as an id or a date. This is where a merge that passes by luck becomes visible.

*What if the merge scores worse?*
The traces of the tasks that got worse are read before anything is changed. Usually, the kit says, a rule was lost in the merged prompt or a tool description no longer says when to use the tool. Claude recommends the fix, and if the person agrees, it is run as its own variant with its own comparison.

*And if the fix does not help?*
Claude recommends reverting and notes what was learned in `PLAN.md`.